A fashion label sells in several countries under one international filing and holds a separate European Union registration. Its brand manager wants to know whether a single renewal covers everything. The portfolio skill in the ip-legal plugin of Anthropic's claude-for-legal repository lists the mechanics. A Madrid International trademark registration has a 10-year term, renewable at WIPO. Individual designated countries may still have their own local use or declaration requirements; the skill's example is the US §71 filing. EUIPO trademarks renew every 10 years and have a 6-month grace period with a surcharge. Because these rules reflect public requirements as of the skill's build date, it directs users to confirm deadlines in WIPO Madrid Monitor, EUIPO eSearch or the relevant national registry before acting.